# Briefing: The On-Call Kit and Its Sample Incident Threads

**What the kit is.** The On-Call Kit, published in the GitHub repository `anthropics/oncall-kit`, puts Claude in a team's incident channel. According to its README, Claude investigates when an alert fires and posts a first-pass diagnosis with a link behind every claim. A human decides what to do, and Claude then watches the fix land and writes down what was learned. The README marks the project as a reference implementation that is not maintained and does not accept contributions.

**What it contains.** The kit holds playbooks, templates and a guided setup that drafts the playbooks from a team's own incident history. Its skills, which are markdown instruction files that each tell Claude how to do one job, name no specific vendor. They refer to capabilities such as the metrics source, the log store, the pager and the code host, and a generated file, `STACK.md`, maps each capability to the tool that the channel has connected.

**The invented incidents.** The repository also carries fictional incident threads as test fixtures, stored under `test-fixtures/corpus/threads/`. One example is `INC-2034.md`, dated 2026-06-30 and labeled "FICTIONAL — test fixture" in its title. It is sample data and should not be read as an account of a real event.

**What the example shows.** In `INC-2034.md`, `alerts-bot` announces a `runner-capacity` alert, and a responder named Priya Shah triages it in the incident channel. She traces the problem to an autoscaler stuck on cloud API errors, gives restarting the autoscaler as the fix, and resolves the incident at the `+26m` mark, when metrics are back to baseline. Claude posts no message in this particular thread.